Three complaints came back from the pilot of a multiagent reviewer at a solar-panel installer's software team: plans cannot react to results, records are tied to one machine, and long sessions launch too many helpers. Hana needs to know whether one fix covers them all.

The pilot is based on Anthropic's orchestration mode example, a small Python script for the Claude API where `claude-opus-5-6` sends subtasks to parallel subagents through a Workflow tool. A production harness typically makes three separate upgrades:

- **Sandboxed orchestration scripts** go beyond the flat subtask list. The model writes a short program with branching, loops and reduce steps, run in an isolated interpreter.
- **Durable journaling** replaces the local JSON file with a store that survives restarts and tolerates concurrent writers across machines.
- **Budget enforcement** extends subagent counting from one Workflow call to the entire session, with a hard cap.

Hana's three complaints map to them in that order.